**Who gets emailed when Claude Platform on AWS stops our requests over spend? Is it always the address we used to sign up on AWS Marketplace?**

Not always. The recipients depend on which threshold blocked the requests:

- **Usage tier's monthly cap:** the organization's **Email recipients**, plus the AWS Marketplace sign-up address.
- **Organization spend limit that you set:** the organization's **Email recipients** and nobody else.
- **Workspace spend limit that you set:** that workspace's **Email recipients**, configured under **Workspace limits** in the Claude Console, or the organization's recipients when the workspace has none. The AWS Marketplace sign-up address is notified as well.

The organization spend limit is therefore the one case in which the sign-up address isn't automatically included.